# Design note: a custom `Transport` for the Python Agent SDK

**Context.** Our application needs to reach the Claude process over a remote connection instead of a local subprocess. The Python Agent SDK provides `Transport` for this purpose. It is an abstract base class for custom communication channels, imported with `from claude_agent_sdk import Transport`, and `query()` accepts an instance through its optional `transport` parameter.

**Interface to implement.** A subclass must supply all six abstract methods:

| Method | Async | Job |
| :- | :- | :- |
| `connect()` | yes | Opens the transport and readies it for communication |
| `write(data)` | yes | Sends raw data, which is JSON followed by a newline |
| `read_messages()` | no, returns an async iterator | Yields parsed JSON messages |
| `close()` | yes | Shuts the connection and cleans up resources |
| `is_ready()` | no | Returns `True` when the transport can send and receive |
| `end_input()` | yes | Closes the input stream, such as stdin for a subprocess transport |

**What is configured elsewhere.** `query()` takes `options` separately from `transport`, so configuration stays in `ClaudeAgentOptions`. The environment fields are `cwd`, `cli_path`, `settings`, `add_dirs`, `env`, `extra_args` and `setting_sources`. The extension fields are `agents` (a dict of `AgentDefinition` values), `plugins` and `skills` (a list of strings or `"all"`). The flags `include_partial_messages`, `include_hook_events`, `forward_subagent_text` and `verbatim_prompts` are `False` unless we set them.

**Risk.** `Transport` is a low-level internal API. Its interface may change in future releases, and our implementation would have to be updated to match. We will compare our subclass against the base class whenever we upgrade `claude-agent-sdk`.